Transcription & Subtitles, a Claude marketplace plugin that converts speech in MegaScenes library audio and video files into text and timestamped SRT subtitles, has a second capability for video. It can save a copy of the video with the subtitles drawn in. That subtitled copy goes back to the user's MegaScenes library, the same place the source file came from.